# How to rename a Claude Managed Agents memory store on Amazon Bedrock with curl

A memory store is a named container for agent memories. These steps change its name through the beta Update a Memory Store endpoint on Amazon Bedrock.

**1. Choose a valid name.** The `name` body parameter takes 1 to 255 characters, and control characters are not allowed in it.

**2. Consider the directory.** Each session created after the rename uses the new name for the store's directory under `/mnt/memory/`. Check any agent instructions that spell out the old directory name before starting new sessions.

**3. Set the shell variables.** The command reads `AWS_REGION`, `MEMORY_STORE_ID`, `AWS_ACCESS_KEY_ID`, `AWS_SECRET_ACCESS_KEY` and `AWS_SESSION_TOKEN`.

**4. Send the request, signed with AWS SigV4.**

```bash
curl https://bedrock.$AWS_REGION.amazonaws.com/anthropic/v1/memory_stores/$MEMORY_STORE_ID \
    -H 'Content-Type: application/json' \
    -H 'anthropic-version: 2026-10-21' \
    -H 'anthropic-beta: managed-agents-2026-04-01' \
    --aws-sigv4 "aws:amz:$AWS_REGION:bedrock" \
    --user "$AWS_ACCESS_KEY_ID:$AWS_SECRET_ACCESS_KEY" \
    -H "x-amz-security-token: $AWS_SESSION_TOKEN" \
    -d '{"name": "Project Notes"}'
```

The `--aws-sigv4` option makes curl sign the call using the string `aws:amz:$AWS_REGION:bedrock`. The access key ID and secret access key go into `--user`, joined by a colon, while the session token travels in the `x-amz-security-token` header.

Two Anthropic headers appear in the command, and the endpoint lists both as optional. The `anthropic-version` header is a string, set here to `2026-10-21`. The `anthropic-beta` header is an array of AnthropicBeta values, and this call sends one of them, `managed-agents-2026-04-01`.